Before Claude Code can help effectively with a project, Claude needs to understand how that project is structured, what it depends on, which coding style it follows and how its architecture is arranged. One command gathers all of that by having Claude scan the whole codebase and record its findings in a CLAUDE.md file. That command is `/init`, and it belongs at the very start of working with Claude Code on a project.

```
/init
```